**Givebutter app for Claude: donor records and reporting figures**

Givebutter's app in the Claude marketplace gives Claude access to a connected account on the Givebutter fundraising and donor management platform. Its listing says the app can find and summarize donor and contact records, giving history and engagement. The same listing names three occasions for which the app can pull numbers: board updates, grant reports and end-of-month reconciliation.